# Three shell lines that build an eval report, annotated

Once an eval runner has written its results, the Claude API skill turns them into a report with this snippet:

```bash
R="<base directory>/shared/evals/report"
B="$R/build-report.mjs"; [ -f "$B" ] || B="$R/build-report-lite.mjs"
node "$B" .claude/hillclimb/<flow>/
```

**Line 1** spells out where the builders are. `<base directory>` is the "Base directory for this skill" that is shown when the skill loads. Two roots are in play: builder paths hang off the skill's base directory, while `.claude/hillclimb/<flow>/` is relative to the user's project. Because of that split, the base directory is written out and there is no `cd` into it.

**Line 2** chooses a builder. It tests for the full viewer, `build-report.mjs`, in the skill directory only, and falls back to `build-report-lite.mjs`. Widening that test to the project would be a mistake. The chosen file runs unattended each round on the user's standing approval, and writes to the skill directory, which is outside the project, still pass through a permission prompt. A `build-report.mjs` that turns up in the repository, or that was copied there, is never executed.

**Line 3** runs it against the flow directory, which holds the eval's variant results. `bun` takes the place of `node` when that is the runtime on PATH.

Either builder reads the same input and writes the same `trajectory/scores.tsv`, and the report it produces is the deliverable, so no hand-rolled HTML index is needed. The fallback is always available because the lite builder is always extracted with the skill. Its output is a single static `report.html` containing the per-variant summary, a sortable per-case table (primary metric per variant, split, tags, prompt) and a link to every trace file, without inline transcripts or charts.